Spending can seem to vanish from a product-filtered Claude Enterprise Analytics API report once people use Cowork's features inside claude.ai chat. That experience, Chat and Cowork unified, has most of its activity recorded separately from `chat` and `cowork`, so cost and usage reports filtered by product exclude it until the filter names it. The value to add to `products[]` is `chat_cowork_unified`:

```
products[]=chat&products[]=chat_cowork_unified
```